# Decision Guide: Set Once for the Practice, or Set per Matter?

Anthropic's litigation-legal plugin, part of the claude-for-legal GitHub repository, separates settings that hold across an in-house practice from choices that belong to one dispute. Its `/cold-start-interview` setup skill captures the first kind and deliberately defers the second. Demand letters are split between the two.

**Is the question about a demand letter's tone, time limits, marking or signer?** Leave it for the matter. The interview does not ask about demand posture. `/litigation-legal:demand-intake` and `/litigation-legal:demand-draft` ask when they need the answer. The skill's stated reasoning is that these calls depend on the relationship, the amount and whether litigation is likely, so "a practice-level default tends to mis-calibrate the specific letter."

**Is it about notifying insurers before a letter goes out?** Answer it at setup. Insurance-tender timing, meaning who is notified and when, before sending, is one of two demand-related items that the in-house path treats as practice-level.

**Is it about whether a demand becomes a matter?** Answer it at setup as well. The second practice-level item is the materiality threshold for matter creation: below a dollar amount that the team sets, the demand is recorded only, and above it a matter is created.

**Is it about how legal holds are run?** This also belongs in setup. The interview takes the team's hold template, issuance protocol and refresh cadence, and the `/legal-hold` skill relies on that house template when it issues, refreshes and releases holds.

Exemplar demand letters are still welcome during setup, since the House style pillar lists them among the documents Claude asks to read before its structured questions.